Publishing an accepted library submission into a plugin updates which version of the plugin is served. So does a saved or synchronized version taking over as the served version, and so does an explicit pick by an administrator or the owner. The Claude API's compliance endpoint, `GET /v1/compliance/activities`, groups all three paths under the activity type `claude_plugin_served_version_updated`.